**Why a telemetry label in project settings has no effect in a local Code tab session**

A developer adds a custom telemetry attribute or service name to a user, project or local settings file, opens a local session in the Code tab of Claude Desktop, and finds the label missing from the export. Claude Code skips those files for two variables whenever no managed source supplies either one, since Desktop provides its own values in these sessions. The two variables affected are `OTEL_SERVICE_NAME` and `OTEL_RESOURCE_ATTRIBUTES`.